# Briefing: what must be in place before building on the Zoom Cobrowse SDK

This briefing summarizes the prerequisites listed by the zoom-cobrowse-sdk skill, part of the partner-built Zoom plugin in the anthropics/knowledge-work-plugins GitHub repository. Co-browsing here means a support agent viewing a customer's browser session in real time.

**Product and account.** Cobrowse is not sold as its own product; the skill describes it as a feature of the Zoom Video SDK. A team needs three things: a Zoom Workplace account with SDK Universal Credit, a Video SDK App created in Zoom Marketplace, and the Cobrowse SDK credentials shown on that app's Cobrowse tab.

**Credentials.** Opening the Video SDK App at marketplace.zoom.us and going to the Cobrowse tab yields four values: SDK Key, SDK Secret, API Key and API Secret. The last two are optional. They serve REST API calls, are private, and belong on the server only.

**Browsers.** The skill lists support for Chrome 80+, Firefox 78+, Safari 14+ and Edge 80+. Internet Explorer is not supported.

**Network.** Pages must be served over HTTPS, with plain HTTP working only on loopback or local development hosts. Cross-origin requests to `*.zoom.us` have to be allowed, and the site's CSP (Content Security Policy) headers must allow Zoom domains.

**Cookies.** Refresh reconnection, the recovery of a session after a page refresh, works only when third-party cookies are enabled. The skill also warns that a browser's privacy mode may limit certain features.